**Q: For Anthropic's Email Agent Demo I assumed `EMAIL_PASSWORD` is just the password I sign in to Gmail with. Correct?**

No, that variable needs something else. To connect the Email Agent Demo (Anthropic's local-only sample email client built on Claude and the Claude Code SDK) to Gmail over IMAP, Gmail requires an App Password instead of your regular Google account password. An App Password is a separate 16-character password that you generate in your Google account, and it is available only once 2-Factor Authentication is enabled. Put that value in the demo's `.env` file:

```env
EMAIL_PASSWORD=your-16-char-app-password  # NOT your regular password!
```

The demo stores this credential as a plain text environment variable, so run the application only on your personal machine.